**We'd like a rule such as "only people on the support team can close tickets through the agent." Self-hosted Claude Managed Agents with single sign-on. Can the agent token support that, and what are the traps?**

It can, with two cautions. Under single sign-on, the agent identity token of a tool call can name the caller that created the session, in the `actor_sub` and `actor_iss` claims.

First, `actor_sub` isn't approval. The model chooses each call, so the claim doesn't mean that the person agreed to close that ticket.

Second, the claim can be absent. Tokens that can lack it include a tool listing's token, the token of a subagent's call, and every token of a session that the server API key created. Since your rule depends on the caller, have the MCP server or gateway refuse a tool call that has no `actor_sub`.